**Four ways a bulk form update can go wrong**

Non-existent field names, values that conflict, skipped required fields and wrongly applied updates are all possible when Claude edits a PDF form in bulk and nothing checks its work. A job of 50 fields based on a spreadsheet leaves room for each of these. An Agent Skill, meaning a package of instructions and scripts for Claude, can fix this by having Claude write its intended edits to a plan file that a script validates first. In the PDF form example, that intermediate plan file is `changes.json`.